Suspend session deletion is a setting in Claude Desktop on third-party clouds, written in configuration as `sessionRetentionHold`. While it was in effect, it kept idle sessions from being deleted. Anthropic's Claude changelog marked the setting as deprecated in an entry dated November 3, 2026, and announced that it stops working on December 17, 2026. The entry, titled "Suspend session deletion ends December 17", is filed under the Desktop surface and the IT and admins department.